**Fast mode in Claude Code on a network that blocks `api.anthropic.com`**

Claude Code checks whether fast mode is available with a direct request to `api.anthropic.com`, and some networks block that request so the check fails. On those networks you can tell Claude Code to count the failure as "available". A reply of "disabled by your organization" continues to be respected. The environment variable for this is `CLAUDE_CODE_SKIP_FAST_MODE_NETWORK_ERRORS`, and the value to give it is `1`.